An address like `https://example.com/client.json` qualifies as an MCP client identifier because it has both the "https" scheme and a path component, `/client.json`. A URL with the "http" scheme fails the rule, and so does one that lacks a path. These are MUST-level conditions on the `client_id` URL for clients using Client ID Metadata Documents in the Model Context Protocol (MCP) specification (2026-07-28), which also obliges the client to host that JSON metadata document at an HTTPS URL.